Counting unfunded commitment toward an alternatives allocation target, or leaving it out, can materially shift whether a household looks on target. A brief that reports the percentage must therefore disclose if it rests on net asset value (NAV) by itself or on NAV with unfunded commitment added. Where the advisor hasn't yet stated the firm's practice, the question is raised at the end of the brief. Anthropic's Claude for Financial Advisors plugin gives Claude this rule in its alts-brief skill.